Priya translates technical manuals for a living and keeps her glossaries, style guides and past translations in one Claude project. The pile keeps growing, and before she commits to a subscription she wants to know which plans let a project hold more material than fits in Claude's context window.

The feature she needs is retrieval augmented generation (RAG) for projects, which lets Claude search a large body of uploaded project knowledge rather than load all of it at once. RAG for projects is available on the paid Claude plans: Pro, Max, Ultra, Team, and Enterprise. Working alone or inside a translation agency, Priya gets the feature on any of those five plans. Once she is on one of them, she has nothing to configure, because Claude turns RAG on automatically when her project knowledge approaches the context window limit.